The mobile developers at a retail company report that they can no longer reach the shared memory their colleagues use in Claude Code. Kwame, the IT administrator, wants to see whether their group was taken off the access list.

In the Claude Compliance API feed, `claude_code_team_memory_acl_updated` records that an RBAC (role-based access control) group was added to or removed from the Claude Code team-memory ACL, its access control list:

```
GET /v1/compliance/activities?activity_types[]=claude_code_team_memory_acl_updated
```

Two required fields describe the change. `group_id` is the tagged ID of the RBAC group, and `action` is `"set"`, `"removed"` or `"unspecified"`. A `"set"` covers both adding a group and updating it. Kwame looks for the mobile group's ID with an action of `"removed"`, then reads `actor` to learn whom to ask.